Every HTTP object that the `anthropic` Python SDK 1.x hands to application code keeps its familiar attributes but comes from a different package. That covers the request or response passed to an `http_client` event hook, the response on an `APIStatusError`, the request on an `APIConnectionError`, the `.http_response`, `.headers` and `.url` of raw and streaming responses, and low-level `client.get` or `client.post` calls that used `cast_to=httpx.Response`. In 0.x these were `httpx` types; in 1.x their package is the fork `httpx2`.

```python
import httpx2

def log_response(response: httpx2.Response) -> None:  # event hook
    print(response)
```